**Q: Where does the `betas` list go on a streaming call?**

*Ruby, Claude API. Already streaming. Adding a beta feature. Do I rewrite my text loop?*

Your loop can stay as it is; what changes is the call that creates the stream. In the Anthropic Ruby SDK, streaming with beta features goes through the beta namespace, with the beta names passed in `betas:`:

```ruby
stream = client.beta.messages.stream(
  model: :"claude-opus-5-6",
  max_tokens: 64000,
  messages: [{ role: "user", content: "Write a haiku" }],
  betas: betas
)

stream.text.each { |text| print(text) }
message = stream.accumulated_message
```

In this code, `betas` is an array holding the names of the beta features you need. `client.beta.messages.stream` offers the same helpers as `client.messages.stream`, and the same ordering holds: use `stream.text` before `stream.accumulated_message`, since a consumed stream yields no text.